Priyanka, a front-end developer, built a two-line bar at the bottom of her Claude Code session, with colored branch names and a clickable repository link. Most of the time it looks fine, but now and then stray characters scramble it.

That bar is Claude Code's custom status line, which runs the shell script set in `statusLine` and displays whatever the script prints. Her colors are ANSI escape sequences, and her link is an OSC 8 hyperlink sequence. Complex escape sequences like these can occasionally produce garbled output when they overlap with other updates to the interface, which explains why the glitch comes and goes.

Her layout adds to the risk: a multi-line status line containing escape codes is more prone to rendering issues than a single line of plain text. If the corruption bothers her, she should try simplifying the script so that it prints plain text.